The Meeting SDK Electron architecture guide is a file in the partner-built Zoom plugin, which lives in Anthropic's knowledge-work-plugins GitHub repository. Titled "SDK Architecture Pattern", it describes how the Electron wrapper for the Zoom Meeting SDK is organized. According to the guide, the wrapper follows a service + controller + event callback model: an app obtains a service or a controller, registers event callbacks, invokes an async action, and receives the result or error codes through a callback.